Three vendors answered a purchasing clerk's request. One filled in the layout she had asked for, while another sent a few lines of prose, and she needs to see what that second reply left out.

The supplier-bid contract of the claude-for-manufacturing plugin handles this with the supplier bid record. The `supplier-quote-request` skill writes one such record per supplier response, at the moment the bid is ingested, so three responses give the clerk three records.

The record mirrors the mandated response format that the request package asked for. That format is defined in the `supplier-quote-request` skill's `reference/bid-comparability.md`. Because the record and the requested format line up, a conforming bid fills every field, and an off-format bid shows exactly where it fell short. The vendor who replied in prose appears with its gaps in plain view.